Choosing among supplier bids is the buyer's decision, and the record kept afterwards shows who made it and when. What the buyer has to work from is a reasoned recommendation, backed by a comparison at each quantity break that is calculated in code and carries source references. To get there, all bids are put into a single supplier-bid shape with unsupplied fields listed. This sequence belongs to the `supplier-quote-request` skill in Claude for Manufacturing.